Player-written quest text is the raw material of a game-localization agent: it packs those strings into JSON and posts them to a translation service. The studio's engineer dislikes the idea of the service key being written into payloads made from such text.

Claude Managed Agents offers a narrower setup on the vault's `environment_variable` credential, a secret that the sandbox sees as a placeholder until the request leaves. Its `injection_location` field selects which parts of the request get the real value:

```json
"injection_location": { "header": true }
```

Most services read an API key from a request header, so this setting fits them. The body is the broader exposure surface, because request bodies are often assembled from content the agent is working with, exactly like the quest text. Given at creation, the object above leaves `body` at `false`. The engineer should first confirm that the translation service authenticates by header.